What the business owner receives at the end of DocuSign routing is a link to an unsent draft envelope, together with a request to check where the signature fields landed and to confirm in the chat once they are ready to send. Two fields are in place by then, Signature and Date Signed, both on the line at the foot of the offer letter where the candidate accepts. This is how job-post-builder, a skill in Anthropic's Small Business plugin, tells Claude to finish the browser flow.